**Writing the event handler for our Managed Agents integration. Can web search or fetch config still fail at runtime after the create call succeeded, and what should the handler do?**

Yes, it can. A Claude Managed Agents (beta) session checks the `web_search` or `web_fetch` configuration again when it first initializes the tool. A setting that the API accepted earlier may no longer be valid at that moment, and the session then emits a `session.error` event and returns to `idle`. It makes no retry.

To continue the session, correct the setting by updating the session's tools, then send a new `user.message`. Between those steps, update the agent as well, so that sessions created later start with the corrected configuration.